A safety classifier refusal is the only event that triggers server-side fallback, the Claude API beta enabled by `server-side-fallback-2026-07-01` in which a refused request is retried on another model. Rate limit errors and overload errors don't trigger it. They come back to the caller, and the client is responsible for retrying them.